A product team's operations coordinator already has a welcome checklist in the team wiki, and she spends an afternoon per hire sending meeting invitations. She wants a new plan that reuses what exists and gets onto people's schedules.

Two connectors, or links to outside tools, change what the `/onboarding` skill in Anthropic's HR plugin (anthropics/knowledge-work-plugins) tells Claude to do. If a knowledge base is connected (placeholder `~~knowledge base`), Claude is told to link relevant onboarding docs, team wikis and runbooks, and to pull the team's existing onboarding checklist to customize. If a calendar is connected (placeholder `~~calendar`), Claude is told to create Day 1 calendar events and Week 1 meeting invites automatically.

Each behavior has its own condition. With only the knowledge base connected, the coordinator gets the links and the customized checklist; the automatic invites require the calendar connector.